**Our laptops are locked down and IT won't approve new software. Does that rule out Inference hooks?**

It doesn't, because nothing is installed or deployed on user devices. The hook runs on Anthropic's servers, after the request leaves the client and before the model runs. From there Anthropic calls your AI security server, an HTTPS service that your Claude Enterprise organization or its security vendor operates, for an allow or deny verdict.

That server-side placement is also why coverage is uniform: the hook applies to every governed request in the same way, across all Claude products in your organization. File checks, which are in beta, run on Anthropic's servers too, but they're narrower and cover only some uploads on claude.ai.